# Design note: three button styles in a Claude Code mod

A Claude Code mod takes input through three controls: `Button`, `Input` and `Select`. The user presses Tab to move from one control to another and acts on whichever has the focus. This note covers the appearance of `Button` in a terminal pane, using a step that offers Save, Next and Skip.

Every `Button` runs the callback passed as `onPress`. The styles change how the label is drawn.

```javascript
const noop = () => {} // stands in for real callbacks

Box({
  flexDirection: 'column',
  children: [
    Button({ key: 'save', label: 'Save', onPress: noop }),
    Button({ key: 'next', label: 'Next', hotkey: 'n', plain: true, onPress: noop }),
    Button({ key: 'skip', label: 'Skip', dimColor: true, onPress: noop }),
  ],
})
```

**Default form.** With no style props, Save appears with brackets around its label. This design uses that form for the main action.

**Plain form with a hotkey.** Setting `plain: true` together with `hotkey: 'n'` draws `n: Next`. The brackets are gone, and the `n` is in color.

**Dim form.** `dimColor: true` keeps the brackets and draws the button in gray, which this design uses for Skip, the least important choice.

**Focus.** The button that has the focus draws in inverse video. In this pane, after the user has pressed Tab twice, the second button, `n: Next`, is the inverted one. The mod requests keyboard focus for the pane by opening it with `focus: true`.